**Decision guide: a missing notice or an unclear footprint**

The policy-monitor skill, part of the privacy-legal plugin in Anthropic's claude-for-legal repository, gives Claude instructions for sweeps in which sector-specific notices and the recorded regimes don't line up. A sweep compares recent saved outputs with the team's privacy commitments. The footprint is the list of regimes under `## Regulatory footprint` in the plugin's config.

**The regime is listed and its notice is configured.** Claude is to compare practice with that notice. For VPPA, CPNI, DPPA or another sectoral regime, the reference point is the regime's own notice or consent regime, and the finding is any processing the regime restricts that the configured notice fails to reflect.

**The regime is listed but no notice is configured.** This is a standing gap, repeated on each sweep and never treated as a one-time finding. The output's "Sectoral notice coverage" section shows each regime with its notice path and last-updated date, or the words "NOT CONFIGURED — flag each sweep until resolved".

**The sweep cannot locate the notice.** Claude is told to say so explicitly and not to fall back silently on the website policy alone. The skill's reason is concrete: a fintech data protection officer (DPO) relying on a sweep that ignored GLBA would ship with an outdated regulator-facing notice and no warning.

**The regime is not listed, but its data appears.** The footprint might say "GDPR / CCPA" while scanned outputs show protected health information (PHI), nonpublic personal information (NPI) or student data. Claude is to raise the mismatch before proceeding and ask:

> "Your footprint doesn't list [GLBA / HIPAA / FERPA / COPPA] but this sweep is looking at outputs that involve [category]. Should this regime be added to the footprint, and is there a sectoral notice to diff against?"